A memory resource in the Console at platform.claude.com attaches a memory store to a Claude Managed Agents session while that session is being created. It has three settings: Memory store, Access and Instructions. In the "Agents that remember" workshop from Code with Claude 2026, Memory store is `cwc-memory`, Access is Read & write, and Instructions reads "Track which CwC sessions I have attended, resource links I mention, and anything I flag to follow up on." A memory store is persistent storage that the agent can use across sessions.